A procurement analyst has been asked what the company already knows about a supplier changeover. Some of it was discussed in Slack, some by email, and somewhere there is a long planning document whose requirements she must list.

Her task has two steps, and the Glean plugin for Claude has an agent for each. The enterprise-searcher agent searches enterprise knowledge across documents, Slack, email and other sources to find relevant information on a topic, which suits gathering the scattered material. The doc-reader agent reads and analyzes enterprise documents to extract key information, requirements or structured summaries, which suits the planning document once it is found. In short, enterprise-searcher locates information across sources, and doc-reader draws content out of documents.